A tomato grower's agent adjusts vent and irrigation schedules in a desktop greenhouse-control program, using computer use on Claude Opus 4.8 to work the screen. The developer has tried several screenshot sizes and settled on 1080p, yet the agent's behavior still isn't where he wants it. He assumes image size was the only dial.

There is a second one. Experimenting with effort settings can also help tune how Claude Opus 4.8 behaves in computer use. The effort parameter trades intelligence against token spend, giving up capability for speed and lower cost at the lower levels. Its levels are `low`, `medium`, `high`, `xhigh` and `max`, and `xhigh` is the suggested starting point for agentic use cases.

He can hold the resolution steady, rerun the same schedule changes at different effort levels, and let his own test results decide which combination to ship.